Weeks after adding a translation agent to her coordinator, Lucia notices that the coordinator still uses an old revision of it. She never wrote a version number and had assumed that meant the newest one every time.

The Anthropic Terraform provider treats it differently. In the `anthropic_beta_agent` resource, `multiagent.coordinator.agents.agent` references an agent by `id`, with an optional `version`. An omitted `version` stays at the version that was latest when the agent was added. Removing `version` from the configuration later does not move it forward either, since removal keeps the current version.

An omitted version moves to the latest in two cases: when `id` changes, or when the entry's position in the list changes. Reordering her list could therefore update the translation agent's version as a side effect. To follow new versions, Lucia sets `version` to that agent's `version` attribute.